# Code review: a Python integration of signing in with Claude

A teammate submitted this Python excerpt for signing in with Claude, which is in beta and can change. It shows part of an authorization request and the settings for checking ID tokens, the tokens that identify the person who signed in.

```python
params = {
    "scope": "openid email",
    "nonce": "fixed-value",
    "connection_type": saved_connection_type,
    "prompt": "login",
}
SIGNING_KEYS = [pasted_key]
ACCEPTED_ALGS = ["ES256", "RS256"]
```

**Unused parameter.** Remove `connection_type`. Sign-in has no use for it, nor for `connection_auth_target` or `user_profile_id`, so all three stay out of the request.

**Constant nonce.** Sending `nonce` is recommended, but it should be a random value of at most 512 characters. Since `auth.claude.com` hands it back inside the ID token, the app should check it there.

**Ineffective `prompt`.** `prompt=login` won't cause a fresh Claude sign-in, and `max_age` won't either. Read the `auth_time` claim to find when the person last signed in.

**Pasted key.** Signing keys should be fetched from the `jwks_uri` in the discovery document at `https://identity.anthropic.com/users/.well-known/openid-configuration`. That field points to `https://identity.anthropic.com/users/jwks.json`, and the document's `issuer` is `https://identity.anthropic.com/users`.

**Two algorithms.** The list was copied from `id_token_signing_alg_values_supported`, but one app uses one algorithm. Accept only the app's configured algorithm, except during a switch; this app has the default, ES256. The same caution applies to `subject_types_supported`, which lists `public` and `pairwise` even though an app's `sub` claim is always pairwise.

```python
import secrets

params = {
    "scope": "openid email",
    "nonce": secrets.token_urlsafe(32),
}
JWKS_URI = "https://identity.anthropic.com/users/jwks.json"
ACCEPTED_ALGS = ["ES256"]
```